Several details of the Claude Code display have their own keys. To remove the "Cooked for" duration that follows each response, use `showTurnDuration`. Tips that appear in the spinner while Claude is working can be hidden through `spinnerTipsEnabled`. If you prefer summaries of Claude's thinking to a collapsed stub, the key is `showThinkingSummaries`. A "clear context" option on the plan accept screen comes from `showClearContextOnPlanAccept`. All four are valid in user, project, local and managed settings files.